Dreaming, the Claude Managed Agents feature that reviews past sessions and reorganizes an agent's memory, was announced by Anthropic on May 6, 2026 as a research preview. It sits behind a beta header, and developers need to request access to use it. The header value is:

```
dreaming-2026-04-21
```